**Two fields that make Claude track its sources**

Priya maintains an internal tool that answers questions about her company's equipment manuals, calling Claude through Google Cloud's Vertex AI from Python. Her workaround has been to write "please mention which page you used" in every prompt and then search the reply for page numbers with a regular expression.

Claude's citations feature gives her structured source information instead. Enabling it takes two additional fields on the document block, which is the part of the message that carries the file. The first is `title`, a name for the document that appears in citations. The second is `citations`, set to `{"enabled": True}`, which tells Claude to track where it finds information:

```python
"title": "forklift-manual.pdf",
"citations": { "enabled": True }
```

Both fields sit alongside `type` and `source` in the document block. With them in place, the response includes citation information she can read directly.